A customer support manager wants every ticket that mentions a product, whether agents typed the name in capitals or lowercase. His usual search from Redshift does not carry over to the team's BigQuery dataset. The sql-queries skill in Anthropic's Data Analyst plugin shows why: `ILIKE`, the case-insensitive pattern match, appears in PostgreSQL, Snowflake and Redshift, but BigQuery has no `ILIKE`. There he lowercases the column and uses `LIKE`. When he needs a regular expression instead, each dialect has its own form, and BigQuery's patterns are written as raw strings such as `r'pattern'`.

```sql
-- PostgreSQL, Snowflake, Redshift
column ILIKE '%pattern%'
-- BigQuery
LOWER(column) LIKE '%pattern%'

-- Regex: PostgreSQL
column ~ '^regex_pattern$'
-- Regex: Snowflake
REGEXP_LIKE(column, 'pattern')
-- Regex: BigQuery
REGEXP_CONTAINS(column, r'pattern')
REGEXP_EXTRACT(column, r'pattern')
-- Regex: Redshift
REGEXP_INSTR(column, 'pattern') > 0
```